**Are any query parameters off limits for redaction in the self-hosted Agent Proxy?**

Four are: `x-id`, `uploadType`, `alt`, and `predefinedAcl`. If `SELF_HOSTED_AGENT_PROXY_REDACT_QUERY_KEYS`, the environment variable that masks query values in the check sent to Anthropic, lists any one of them, the proxy refuses to start. Letter case makes no difference, so `UPLOADTYPE` or `Alt` causes the same refusal as the original spelling. Compare your list with these four names before you restart the proxy, and take out any match.